Slack is the chat tool among the MCP connections included with Anthropic's product-management plugin. An MCP connection links the plugin to an outside tool so that it can draw on that tool's data. According to the plugin's README, the Slack connection is there "for team context and stakeholder threads." Chat is one of seven connection categories in the plugin, and Slack is the one tool listed as included for it.